The address ai.chameleon-smarthome.com is where a Claude plugin for Chameleon customers in the European Union makes its connection. The component that connects to this host is the Chameleon Control connector. It comes as part of the Chameleon Control plugin, alongside a skill named `control` and the `/project-health` command.